Several agents work in one Claude Code session on Elena's data pipeline, and a few tasks keep getting closed too early. She wants to trace each opened or closed task back to the particular agent responsible.

The `agent_id` field gives her that link. It is one of the common input fields that Claude Code passes to hooks, which are handlers that run automatically at lifecycle events. On a `TaskCreated` event, `agent_id` identifies the subagent or in-process teammate creating the task. On a `TaskCompleted` event, it identifies the one completing the task.

Two conditions apply. On these events the field requires Claude Code v2.1.290 or later, and it may be absent. Elena's command hook reads the JSON from stdin and supplies a fallback:

```bash
#!/bin/bash
INPUT=$(cat)
AGENT=$(echo "$INPUT" | jq -r '.agent_id // "unknown"')
TASK=$(echo "$INPUT" | jq -r '.task_id')
echo "$TASK $AGENT" >> task-owners.log
exit 0
```